**Worked example: counting, sending and classifying the outcome with the Claude Java SDK**

This example counts a prompt's tokens, sends it to `claude-opus-5-6`, and separates a refusal from a service error.

```java
long tokens = client.messages().countTokens(
    MessageCountTokensParams.builder()
        .model("claude-opus-5-6")
        .addUserMessage("Hello")
        .build()
).inputTokens();
System.out.println("Input tokens: " + tokens);

MessageCreateParams params = MessageCreateParams.builder()
    .model("claude-opus-5-6")
    .maxTokens(16000L)
    .addUserMessage("Hello")
    .build();

try {
    Message response = client.messages().create(params);
    if (response.stopReason().equals(Optional.of(StopReason.REFUSAL))) {
        response.stopDetails().ifPresent(details -> {
            details.category().ifPresent(c -> System.out.println("Category: " + c));
            details.explanation().ifPresent(x -> System.out.println("Explanation: " + x));
        });
    }
} catch (AnthropicServiceException e) {
    e.errorType().ifPresent(type -> System.out.println("Error type: " + type));
}
```

Counting has its own parameter class, `com.anthropic.models.messages.MessageCountTokensParams`, and the number is read with `.inputTokens()`.

A refusal arrives inside the response. Its stop reason is `StopReason.REFUSAL` wrapped in an `Optional`, and `stopDetails()` then holds the structured details. Because `category()` and `explanation()` both return Optionals, the code unwraps each with `ifPresent`.

A service error surfaces as an `AnthropicServiceException`. Calling `errorType()` on it yields an `Optional<ErrorType>` intended for programmatic classification, with values that include `OVERLOADED_ERROR` and `RATE_LIMIT_ERROR`.

No refusal fallback is configured here, and since fallbacks are opt-in, a refused request would end at that point. An application on a provider that has no server-side fallback support can use the Java SDK's client-side option, `BetaRefusalFallbackInterceptor`.